**Finding what a blocked form needs, and catching the token**

A form that can't be submitted yet will say why: on the full-page **New scheduled task** form for Claude Code cloud scheduled tasks, which are in research preview, move the pointer over the unavailable button to see the remaining requirements. Once submission goes through, you land on the task's detail page. Anyone who selected an API trigger, which lets an HTTP request start the task, gets one chance to copy the credential, because it is shown only once. It appears in the **API token** dialog, which opens after you click **Create**.